# Design note: a report of how Safety Cases ended

Our team wants a monthly count of outcomes for Safety Cases in Enterprise Frontier Safeguards (beta). A Safety Case is a request from Anthropic to investigate a set of messages. Anthropic writes it to `review-cases/<id>.json` in our Case bucket, adds a Transcript (a readable copy) for each message it holds a copy of, and waits for our response file under `review-responses/`.

**Where the outcome comes from.** Writing a response does not close anything on our side. Anthropic closes the case and records that by updating the same file in place. The report therefore reads `status` from the current file and does not infer closure from our response.

**Report rows.**

| Value in the file | Meaning |
| --- | --- |
| `status.type` is `open` | Not closed yet |
| `status.reason.type` is `responded` | Anthropic has our response |
| `window_ended` | No valid response within 7 calendar days of `created_at` |
| `ended_by_anthropic` | Anthropic ended the case before the 7 calendar days were over |
| Closed, `status.reason` is `null` | Anthropic gave no reason |
| Any other value | Shown verbatim, since Anthropic can add values |

**Counting.** Rows are keyed by case `id`. If the report is ever fed from an Amazon EventBridge rule, one file can match more than once, for example at creation and again at closing, so counting events would overstate the number of cases.

**Read-only access to case files.** The job never edits a Safety Case file, never moves it to an archive folder, and never deletes one whose `status.type` is `open`. When Anthropic cannot find a valid file, it writes no closed version, and the outcome would never reach the file this report reads.